**Turning an array of names into a keyed object**

A music-festival app stores the tools Claude may use as a plain list of two names and pastes that list into each request. The developer is leaving the old request format and sees no array field to paste it into.

That list was `tool_configuration.allowed_tools`, part of the deprecated `mcp-client-2025-04-04` version of Claude's MCP connector, the beta feature that connects the Messages API to remote Model Context Protocol servers. The replacement is the allowlist pattern in an MCPToolset, an object placed in `tools`. An old `"allowed_tools": ["tool1", "tool2"]` becomes:

```json
{
  "type": "mcp_toolset",
  "mcp_server_name": "example-mcp",
  "default_config": {"enabled": false},
  "configs": {
    "tool1": {"enabled": true},
    "tool2": {"enabled": true}
  }
}
```

Both parts make up the pattern: `default_config.enabled: false` switches tools off by default, and each allowed name becomes a key in `configs` set to `"enabled": true`. The migration also moves the header to `mcp-client-2025-11-20`.